Keepers at an aquarium asked Claude for the feeding rota and received an error. The developer read fifteen minutes of container output and found startup noise and other calls, but not one line about this request.

The rota server sits behind a Claude Enterprise MCP tunnel, and empty logs have their own follow-up. Two logs matter: the tunnel client's, which covers the connection to Anthropic, and the proxy's, which covers routing to the MCP server. On Docker Compose, run these in the deployment directory:

```bash
docker compose logs --since 15m tunnel-client
docker compose logs --since 15m mcp-proxy
```

When neither shows anything for the request, go to the troubleshooting case "Adding the connector fails, or no tools appear" and do three of its checks: organization, certificate and route. A research preview tunnel in claude.ai needs release 3.0.0 or later for these steps.